Notra, a plugin in the Claude Marketplace, is described in its listing as doing two things for teams. The first is helping them understand how their brand appears in AI search. The second is letting them make improvements based on what they learn. Both claims come from Notra's own marketplace description.